A contractor has been handed one identifier for a stored credential and asked to reference that credential from the client's Terraform code. He wonders whether a single value is enough to find it.

It is not. In the Anthropic Terraform provider (`anthropics/anthropic`, in public beta), the `anthropic_beta_vault_credential` data source reads a credential stored in a vault, and it has two required arguments, both of type String. `credential_id` is the unique identifier of the credential to retrieve. `vault_id` is the identifier of the vault containing the credential.

```hcl
data "anthropic_beta_vault_credential" "client" {
  credential_id = var.credential_id
  vault_id      = var.vault_id
}
```

Because both are required, the contractor has to ask the client for the vault's identifier too. A display name can't stand in for either value, since `display_name` is a read-only attribute of this data source.